`billing_policy` is the part of a Claude API request that triggers the Linked billing beta header requirement. Requests that send it need the beta header `user-profiles-billing-2026-10-01`, and requests that leave it out don't. Linked billing belongs to Claude Platform OAuth, a prerelease Beta Service whose endpoints, parameters and behavior can change during the beta and which might not be suitable for production use.